# Design note: laying out Slack channels for Claude Tag

Channel structure decides two things for Claude Tag (Claude in Slack, on Team and Enterprise plans): how spend is reported and capped, and where memories go.

## One channel per team gives you budgets

Claude Tag shows spend per channel, not per user. When each channel maps to a team, the per-channel breakdown reads as a per-team report and per-channel limits behave as team budgets. Organizations on an Enterprise plan can also pull per-user rows from the Analytics API's cost endpoint, grouped by `claude_tag_user_id`.

A team budget is a ceiling, not a reserved amount. Every channel's spend counts toward its own limit and the organization-wide limit at once, and Claude Tag declines new work in the channel as soon as either is reached. Work done in group DMs is counted in the same manner, with the default limit for channels applied to each group DM.

## Public or private sets the direction of memory

Claude Tag records memories while working.

| Channel type | Relationship to shared workspace memory |
|---|---|
| Public | Can add to it; a note saved there is available when someone asks in another channel |
| Private | Reads it, but writes only to the channel's own store |

The cross-channel reach of public notes is by design. A team that wants its notes reusable across the workspace should work in a public channel. A team that doesn't want that sharing should use a private one, where it still benefits from the shared pool while nothing Claude Tag learns flows back into it. Memory from direct messages and from other workspaces stays separate whichever type you choose.